**Installing the MCP Apps skills plugin in Claude Code**

The MCP Apps skills plugin guides Claude Code through developing MCP Apps, the interactive UI that an MCP server renders inside a Claude conversation. Install it by running two commands in Claude Code, in this order:

```text
/plugin marketplace add modelcontextprotocol/ext-apps
/plugin install mcp-apps@mcp-apps
```

Once the plugin is installed, ask the agent to "Create an MCP App" or to "Add a UI to my MCP tool".